A vendor ships its Claude Code plugin through a catalog entry that builds the plugin by running a command. Noor, an integration engineer at a customer, tries to install it and is stopped:

```text
Command-sourced plugins are disabled by your organization's managed settings
The plugin was not installed or updated and its command was not run.
```

The plugin has a `command` source, meaning the marketplace (the catalog) declares a command that produces it. When an administrator sets `disableCommandPluginSources` in managed settings, Claude Code refuses to run that command, on updates as well as installs. Setting `allowManagedHooksOnly` alone does the same while `disableCommandPluginSources` is unset.

Noor asks her administrator whether the plugin can be published from a source type that the policy allows.